A command-line tool that drafts changelog entries from commit messages asks Claude one question and then spends several minutes building packages. Its author wants the network connections released right after the reply and has tried deleting the variable to hurry that along.

By default, the Anthropic Python SDK closes its underlying HTTP connections whenever the client is garbage collected. To tie the closing to a known point in the code, he can use the client as a context manager. The HTTP client closes automatically when the `with` block exits:

```python
from anthropic import Anthropic

with Anthropic() as client:
    message = client.messages.create(
        model="claude-opus-5-6",
        max_tokens=1024,
        messages=[{"role": "user", "content": "Summarize these commits."}],
    )

# HTTP client is automatically closed
```

Where a `with` block doesn't fit the program's structure, calling the client's `.close()` method closes it manually.